**An API key left in the shell overrides the admin token**

A developer whose shell already exports a Claude API key has one thing to undo before setting up a customer-managed encryption key (CMEK) on Claude Platform. The Admin API calls for CMEK use an access token with the `org:admin` scope, yet the SDK and the `ant` CLI send the API key whenever both credentials are in the environment. Removing `ANTHROPIC_API_KEY` and placing the token in `ANTHROPIC_AUTH_TOKEN` lets a plain Python SDK client use the token:

```python
client = anthropic.Anthropic()
```